**A 404 from a connectors endpoint**

A 404 Not Found from a path such as `GET /v1/organizations/connectors` can come from a missing request header. These paths belong to the Admin API's Connectors API, a beta offered to Claude Enterprise organizations except those that have HIPAA readiness enabled. The opt-in is needed on each call, so the request should be checked for this line:

```
anthropic-beta: ce-connectors-2026-09-16
```